Switching a Claude Managed Agents environment from `limited` to `unrestricted` networking removes the environment's hold on the web tools, since `allowed_hosts` restricts `web_search` and `web_fetch` only in the `limited` case. A restriction that has to survive such a change belongs with the tool instead of the environment. Each web tool's entry in the toolset's `configs` array accepts a list that works whatever the environment is: `allowed_domains` for the only reachable hosts, or `blocked_domains` for hosts that stay out of reach.